The ledger-card pattern is the layout used by HTML artifacts in Anthropic's Small Business plugin, as defined in its shared artifact style guide. Content sits in bordered panels: a `--paper-raised` surface on the `--paper` page background, with a `1px solid var(--line)` border and `padding: 1.5rem`. Corners use `border-radius: 6px`, which the guide calls a slight, deliberate radius, as opposed to `rounded-lg` everywhere by default.

```css
.panel {
  background: var(--paper-raised);
  border: 1px solid var(--line);
  border-radius: 6px;
  padding: 1.5rem;
}
```